**I enabled one MCP tool in Configs. Is that already an allowlist?**

*Using the Claude API MCP connector from Go. My toolset has `Configs` with `search_tickets` set to enabled and nothing else. I want that to be the only tool Claude sees. Done?*

One piece is missing. Allowlist mode in the MCP connector (beta) has two steps: switch the server's tools off by default, then switch on each tool you want. The first step is `DefaultConfig` on `anthropic.BetaMCPToolsetParam`, set to `Enabled: anthropic.Bool(false)`. Your `Configs` entry is the second step.

```go
{OfMCPToolset: &anthropic.BetaMCPToolsetParam{
    MCPServerName: "my-server",
    DefaultConfig: anthropic.BetaMCPToolDefaultConfigParam{Enabled: anthropic.Bool(false)},
    Configs:       map[string]anthropic.BetaMCPToolConfigParam{"search_tickets": {Enabled: anthropic.Bool(true)}},
}},
```

To expose another tool later, add its name to `Configs` with `Enabled` true. This entry belongs in the `Tools` of a `client.Beta.Messages.New` request whose `MCPServers` declares `my-server`.